**Q: I saw that Anthropic's Small Business plugin has a whole file of QuickBooks traps. I take it they're steering people toward Xero or NetSuite instead?**

No. The file, `small-business/shared/quickbooks-report-traps.md` in the knowledge-work-plugins repository, labels itself connector-specific: it documents the real behaviour of one connector and calls itself "a gotcha list, not a preference for or against QuickBooks," pointing to `connector-neutrality.md`.

It also doesn't claim the alternatives are cleaner. For MYOB, NetSuite and Xero, the file says the same read-the-rows discipline (totalling a report's rows yourself instead of trusting a summary) "almost certainly applies." It adds a caveat, though: nothing in the file has been verified against those three.